A JWT token signed by the backend is what a React Native Zoom Video SDK app uses to enter a session. Joining is the third of six steps recommended by the video-sdk skill of the Zoom plugin, a partner-built Claude plugin in Anthropic's knowledge-work-plugins repository, and the skill words it as "Join session using backend-signed JWT token." The call that carries out this step is:

```text
joinSession(joinConfig)
```